# Plugins in an organization: testers, Owners, and release

A Claude plugin is a folder that groups skills, MCP connectors, commands, and agents so that people add them as one unit. When a company builds one, the work passes from a group of testers to whoever has the authority to release it.

Group testing works through a shared repository. Instead of passing zip files around, the team pushes the plugin folder to a Git repository set up as a marketplace, meaning that the repository has a `marketplace.json` listing the plugin. Each tester opens their plugins page in claude.ai, selects **Add > Add marketplace**, and supplies the repository URL. The benefit is consistency, since everyone installs the same copy.

Release can then follow any of three paths: distribution through the organization, through the team's own marketplace, or through Anthropic's directory. On Team and Enterprise plans, two of those paths depend on the Owner role.

The first is internal rollout. An Owner on a Team or Enterprise plan can make the plugin available to the organization's members, or can have it installed by default for them. A finance team's `expense-reports` plugin, for example, could be installed by default so that members already have it.

The second is directory submission. Submitting is open to anyone on a paid Claude plan, with no partner program application needed first. On Team and Enterprise plans, though, an Owner is the one who submits. A developer on an individual paid plan can submit directly, whereas a developer inside a Team or Enterprise organization hands that step to an Owner.